**Q: We want the sign-up prompt for our Claude connector live on the day our OAuth app gets approved. Is one combined submission possible?**

It can be. Signing in with Claude is in beta, and when you publish its OAuth app, the Claude Console's publish dialog box might display **Include your connectors**. Connectors submitted that way go to review along with the app. Anthropic can then turn on the **Continue with Claude** dialog box, which Claude shows to people adding your connector, as soon as it approves the app.

Choose this route only if you can show your Claude sign-in button to everyone at that moment. People who sign up through the dialog box rely on that button to sign in again.